Owen owns a climbing gym. Tonight he needs to put a new member on a monthly plan and clean up a batch of miscategorized equipment purchases. He would like Claude's help, and he wants to know which part of his finance plugin handles edits.

In the Windsor.ai for Finance plugin, that is the `finance-manage` skill. Its description says it makes "confirmed changes in Stripe and QuickBooks Online through Windsor.ai". On the Stripe side, these include creating customers and subscriptions. On the QuickBooks side, they include creating, importing, updating, recategorizing, voiding and deleting transactions.

Owen's new member calls for a Stripe customer and subscription, and the equipment purchases call for recategorizing in QuickBooks Online. Both are on the list, and both are the kind of change that the skill describes as confirmed.